**Q: Is there one config for the advisor that I can paste into both a Messages API call and a Claude Managed Agents agent?**

No, each API enables it its own way. The advisor (beta) lets a faster executor model consult a more capable advisor model for guidance mid-generation.

On the Messages API it is a tool. Add an entry of type `advisor_20260301` to the request's `tools`, name the advisor in that entry's `model` field, and send the beta header `advisor-tool-2026-03-01`. The request's top-level `model` is the executor.

On Claude Managed Agents it is an agent setting. Put this inside the agent's `multiagent` block, filling in the advisor model:

```
"advisor": {"type": "enabled", "model": ...}
```

The advisor model appears in both forms, but one lives in `tools` on a request and the other in `multiagent` on an agent.